A code-review product offers customers a model picker and a slider for how hard Claude should work. The developer needs to know which slider positions to gray out for each model.

The slider maps to the effort parameter, sent as `output_config.effort` in the Messages API. Its two highest levels, `xhigh` (extended capability for long-horizon work) and `max` (absolute maximum capability), aren't offered everywhere.

Both levels work on Claude 4.7 and later models, such as Claude Opus 4.7 and Claude Opus 4.8. Outside that group, exactly three models accept `max`: Claude Mythos Preview, Claude Opus 4.6 and Claude Sonnet 4.6. None of the three supports `xhigh`.

So when a customer picks Claude Sonnet 4.6, the interface should disable `xhigh` and keep `max`. For `claude-opus-4-5-20251101`, which supports effort but belongs to neither group, it should disable both.